Participants in an architecture firm's design reviews often switch their cameras off and on again mid-call. The developer of the firm's Windows review tool needs the app to tell which of the two just happened and react accordingly.

In the Zoom plugin's Windows Canvas API example, from Anthropic's knowledge-work-plugins repository, the `onUserVideoStatusChanged` callback handles both directions. For each remote user, it reads a `ZoomVideoSDKVideoStatus` with `user->GetVideoPipe()->getVideoStatus()`. If `status.isOn` is true, it is safe to subscribe, which lets the Zoom Video SDK render that user's video into a window. Otherwise the video has been turned off, so the handler unsubscribes.

```cpp
ZoomVideoSDKVideoStatus status = user->GetVideoPipe()->getVideoStatus();
if (status.isOn) {
    // NOW it's safe to subscribe
    SubscribeToUser(user);
} else {
    // Video turned off - unsubscribe
    UnsubscribeFromUser(user);
}
```

The local user is skipped earlier in the loop, since self video is handled separately.